# A reply to a Go developer asking how to lift a session's spend limit

You asked how to let a paused Claude Managed Agents session finish without its budget, the hard spend cap set when the session was created. Managed Agents is in beta (header `managed-agents-2026-04-01`) on the Claude API, Claude Platform on AWS and Claude Models on Google Cloud (Anthropic managed).

The removal is a session update that carries an explicit null. In Go, the field looks like this:

```go
Budget: param.NullStruct[anthropic.BetaManagedAgentsBudgetLimitParam]()
```

Your teammates on other SDKs spell it differently. Java uses `.budget(Optional.empty())`, Rust uses `.budget(Nullable::Null)`, and PHP goes through `requestOptions: ['extraBodyParams' => ['budget' => null]]`. TypeScript takes `budget: null`, Ruby `budget: nil`, C# `Budget = null`, and the CLI `--budget null`. Raw JSON is `"budget": null`, and Python reads:

```python
unbudgeted_session = client.beta.sessions.update(session.id, budget=None)
print(unbudgeted_session.budget)  # None
```

Once the update is accepted, the work that the budget paused starts again by itself, and a `session.updated` event arrives with `budget` set to `null`. Workflow runs that an interrupt paused are the exception, because they stay paused.

Before you ship this, consider that it cannot be undone. After removal, that session can never be given a budget again. If you want more room but still want a ceiling, send a new cap, which resumes the paused work in the same way. The Python version for a $5 limit, with the amount in cents, is:

```python
client.beta.sessions.update(
    session.id,
    budget={
        "type": "limit",
        "max_list_cost": {"amount": "500", "currency": "USD"},
    },
)
```

That value has to be strictly above what the session has already consumed, or the update returns a 400 error.